A snapshot test in a veterinary scheduling product, written in C#, fails after creating an agent. The response shows a field on each built-in tool's settings that the request never contained, and the developer wonders whether the request was malformed.

The request was fine. In Claude Managed Agents (beta, header `managed-agents-2026-04-01`), the `configs` array of `agent_toolset_20260401` holds per-tool settings. The `type` field of an entry is optional on requests, because the server infers it from `name`, but responses always include it. C# and Go spell these `Type` and `Name`.

A request whose entries set only `name`, `enabled` and `permission_policy` is valid with or without `type`, so both of these entries work:

```json
{ "name": "bash", "enabled": false }
```

```json
{ "name": "bash", "type": "bash", "enabled": false }
```

The snapshot should expect `type` in the response.